Whether the code needs organization limits or workspace limits determines which SDK path a Claude developer writes, and the language determines the spelling. For the organization, Java has `client.organization().rateLimits()`, Rust has `client.organization().rate_limits()`, and Python has `client.organization.rate_limits`. For a workspace, the path passes through workspaces first: `client.organization().workspaces().rateLimits()` in Java, `client.organization().workspaces().rate_limits()` in Rust, and `client.organization.workspaces.rate_limits` in Python. All six paths lead to endpoints of the Rate Limits API, which requires Admin API credentials.